A data analyst has a habit in Claude Code: she turns the effort setting down for quick column renames and back up for tricky joins, several times an hour. She expects savings but keeps seeing sluggish replies right after each adjustment.

The habit works against prompt caching, the mechanism that reuses already processed context and bills it at the cached token rate. On most models each effort level has its own cache. Changing the effort level mid-session therefore recomputes the entire request, and the next turn reads the full conversation history with no cache hits. While the cache is still warm, Claude Code asks her to confirm the change first.

The rule has exceptions: some models keep the cached context when effort changes. Unless she knows her model is one of them, the safer course is to pick an effort level at the start of the session.